A contractor for a home security company is attaching outcome labels to each call line from a script, and one permission name he copied has a gap in the middle that worries him.

The gap is in the listing itself. The Zoom plugin for Claude (`anthropics/knowledge-work-plugins`) has a granular scopes reference that gives the OAuth scope, the permission string an app requests, for Zoom Contact Center queue dispositions and disposition sets:

| Endpoint | Scope |
|---|---|
| List queue dispositions | `contact_center:read:list_dispositions:admin` |
| Assign queue dispositions | `contact_center:write:queue disposition:admin` |
| Unassign a queue disposition | `contact_center:delete:queue_disposition:admin` |
| List queue disposition sets | `contact_center:read:list_disposition_sets:admin` |
| Assign queue disposition sets | `contact_center:write:queue_disposition_set:admin` |
| Unassign a queue disposition set | `contact_center:delete:queue_disposition_set:admin` |

The assign scope for dispositions is written with a space, `queue disposition`, whereas the unassign scope uses an underscore, `queue_disposition`.